A solo practitioner who mostly handles leases is asked to look over a client's software collaboration agreement. She worries about overlooking a provision that affects who owns or may use what.

Step 3 of the `ip-clause-review` skill, in Anthropic's claude-for-legal `ip-legal` plugin, is a clause-by-clause review that gives Claude eleven clause types to look for: assignment or work-for-hire, ownership of deliverables, improvements and derivatives, background versus foreground IP, license grants, IP warranties, IP indemnities, moral rights waiver, open source representations, trademark use, and confidentiality or trade secrets. Background IP means pre-existing IP and foreground IP means newly created IP. The skill checks whether the agreement defines them separately and licenses the background IP to the extent needed.

She can run `/ip-legal:ip-clause-review` with a file path, a Drive link or pasted text. Claude produces a block for each clause present, as a draft for her to verify.